An operator looking at the third page of sessions in Claude Managed Agents (beta) asks to see the second page again. The SDK's auto-paginating iterator can't serve that request, because it only moves forward. The application instead issues its own `GET /v1/sessions` call and fills the `page` query parameter with a cursor taken from the third page's response. No other Managed Agents endpoint currently allows this move. The cursor sits in the `prev_page` field, and its value is `null` once the listing is on its first page.